The technical director of a digital agency looks after Sanity accounts for several clients. He wants an overview of what exists, and he also needs to start a fresh project for a new client, preferably without leaving Claude.

The Sanity connector for Claude includes eight project, dataset and configuration tools:

```
create_project
list_projects
get_project_studios
list_organizations
create_dataset
list_datasets
list_embeddings_indices
add_cors_origin
```

For the overview, the names point to list_organizations, list_projects, list_datasets, list_embeddings_indices and get_project_studios. For the new client, they point to create_project, create_dataset and add_cors_origin, the last of which adds a CORS origin. These tools fit what the connector's Claude marketplace listing claims, namely that users can find anything across their projects and set up entirely new projects, configuration included, by chatting with Claude.